Aiko's Python script lets an agent refactor a login module, and she wants to restore the originals after reading the result. File checkpointing in the Python Claude Agent SDK handles this for changes made through Write, Edit, or NotebookEdit. Her `options` set `enable_file_checkpointing=True` and `extra_args={"replay-user-messages": None}`. During the run she saves the first `UserMessage` UUID as the restore point and reads the session ID from the `ResultMessage`:

```python
checkpoint_id = None
session_id = None
async with ClaudeSDKClient(options) as client:
    await client.query("Refactor the authentication module")
    async for message in client.receive_response():
        if isinstance(message, UserMessage) and message.uuid and not checkpoint_id:
            checkpoint_id = message.uuid
        if isinstance(message, ResultMessage) and not session_id:
            session_id = message.session_id
```

To rewind later, she resumes with checkpointing enabled again, sends an empty prompt to open the connection, and rewinds inside the loop:

```python
async with ClaudeSDKClient(
    ClaudeAgentOptions(enable_file_checkpointing=True, resume=session_id)
) as client:
    await client.query("")
    async for message in client.receive_response():
        await client.rewind_files(checkpoint_id)
        break
```